Over five years, Chloe's game studio collected 80 search expressions for risky code, a few of them long and tangled. She plans to move the whole list into Claude Code so that Claude is warned as it edits.

The security-guidance plugin accepts such rules in `.claude/security-patterns.yaml`, which extends its per-edit string match, but two limits affect her plan. The plugin loads up to 50 custom rules, so 80 will not all fit. It also skips regexes that look prone to catastrophic backtracking, in which a pattern can take extremely long to match.

Chloe simplifies the tangled expressions and merges related literal checks, because one rule's `substrings` list can hold several strings:

```yaml
patterns:
  - rule_name: internal_api_key
    substrings: ["sk_live_", "AKIA"]
    reminder: "Hardcoded API key prefix. Load credentials from the secret manager."
```

The YAML file needs PyYAML to be importable.